Left at its default, the Helm chart for Claude Platform's MCP tunnels, a research preview feature, provisions credentials through programmatic access. The chart calls that Managed mode, and the deploy guides call it the programmatic flow under the tab "With programmatic access". Supplying credentials by hand is External mode, or the manual flow, under the tab "Without programmatic access". One value switches between them: `setup.enabled: true` selects the first and `setup.enabled: false` selects the second.